**Q: Uber's ADR: what is it?**

ADR stands for AI Detection and Response, a product that Uber open-sourced. Philip Martin, Uber's Chief Information Security Officer, described it in an Anthropic interview published October 13, 2026, saying that Uber had released it recently. It is designed to do two things in the agent harnesses that Uber deploys, which are where a person enters prompts for a model. The first is to gather real-time telemetry, and the second is to take real-time action. Martin presented ADR as part of the work Uber has done since the very beginning on deploying AI safely within the company.